**Using the Claude Code engine with a graphical session manager**

An organization that deploys Claude Desktop on third-party (3P) may want developers to work with Claude Code through a graphical interface that picks up the app's existing configuration. The embedded Claude Code interface does this: it manages sessions graphically, takes on the Claude Desktop on 3P configuration without a manual step, and runs the identical engine found in the standalone CLI. This interface is called Code, and it appears in the app as the Code tab.